Devon, a procurement analyst at a company on the Enterprise plan, notices that the Claude panel in his browser looks nothing like the one a friend uses on a personal Pro account. He assumes his installation is out of date.

The likely cause is an organization setting. On Enterprise plans, the Claude in Chrome side panel runs as a Claude Cowork session only after an owner or admin has enabled two things for the organization: Claude in Chrome and Cowork in the cloud. Both are required. Until that happens, the side panel stays on the classic experience, which is what Devon is seeing. His next step is to contact his admin and ask for both to be turned on.